**Expenses with no receipt attached**

A deduction may not hold if the expense behind it lacks a receipt, so an accountant acts on two numbers: how many such expenses there are and what they add up to. Claude is told to get both by filtering Expensify, which is searched read-only and also supplies expense totals grouped by category for the deduction side of a quarterly estimate. A 1099 list is not to be built from Expensify, since it lacks suitable contractor payee detail. The skill defining this is tax-season-organizer, from Anthropic's Small Business plugin.